**`lastError: "timeout"` in MCP webhook delivery**

`lastError: "timeout"` marks a webhook attempt that failed because the MCP server stopped waiting for the endpoint's response, after which the server retries. SEP-3415 (MCP Events Extension, 2026-10-05) does not make the waiting time a protocol parameter. It is a server implementation detail, and a value on the order of 5 seconds is common. Endpoints SHOULD respond quickly: persist or enqueue the event, return `2xx`, and carry out heavier processing asynchronously.